**I assumed every Claude API request has to carry its key in `x-api-key`. Is that how I authenticate when retrieving a compliance group too?**

That assumption doesn't hold for the Get Compliance Group endpoint, `GET /v1/compliance/groups/{group_id}`, where `x-api-key` is an optional header. Anthropic's example for this endpoint doesn't send it. The example reads a compliance API key from the `ANTHROPIC_COMPLIANCE_API_KEY` environment variable and passes it in the `Authorization` header as a Bearer token, next to the `anthropic-version` header:

```bash
curl https://api.anthropic.com/v1/compliance/groups/$GROUP_ID \
    -H 'anthropic-version: 2026-10-21' \
    -H "Authorization: Bearer $ANTHROPIC_COMPLIANCE_API_KEY"
```

To follow that pattern, write the word `Bearer`, a space, and then the key as the header's value.